**Do I have to tell Claude which Microsoft app to look in, or can I just ask normally?**

Ask normally. Once the Microsoft 365 connector is connected, you put a question to Claude that needs your Microsoft 365 data, and Claude works out which of the connector's tools it needs and retrieves the relevant content. "Summarize email conversations about the product launch" is enough to start an email search. Requests for actions work the same way, such as "Schedule a 30-minute sync with the design team next Tuesday." Actions rely on write tools, which come included with a personal Microsoft account and must be enabled by an admin for a work or school account. A prompt that names SharePoint or Teams requires a work or school account, since a personal account includes neither.